**Worked Example: Editing an Existing Workbook**

Suppose the Excel agent in `excel-demo` (repository anthropics/claude-agent-sdk-demos) must change `existing.xlsx` without losing its formulas or formatting. The agent's xlsx skill handles this case with openpyxl's `load_workbook`.

```python
from openpyxl import load_workbook

wb = load_workbook('existing.xlsx')
sheet = wb.active  # or wb['SheetName'] for specific sheet

sheet['A1'] = 'New Value'
sheet.insert_rows(2)
sheet.delete_cols(3)

new_sheet = wb.create_sheet('NewSheet')
new_sheet['A1'] = 'Data'

wb.save('modified.xlsx')
```

This code inserts a row at position 2, deletes column 3 and adds a sheet called `NewSheet`. To work with several sheets, a loop over `wb.sheetnames` reaches each one as `wb[sheet_name]`.

The load call leaves out `data_only=True` on purpose. That option reads calculated values, and saving a workbook opened with it would replace the formulas with values for good.

Positions need checking before new formulas go in. The skill's essential checks are to test 2-3 sample references before building a full model, to confirm the column mapping (column 64 is BL, not BK), and to remember that Excel rows are 1-indexed, so DataFrame row 5 is Excel row 6.

After saving, running `python recalc.py modified.xlsx` recalculates the formulas and returns a JSON report. Its `status` is either "success" or "errors_found", and `total_errors` and `total_formulas` give the counts. An `error_summary` field is present only when errors exist, listing a `count` and `locations` such as "Sheet1!B5" for each error type. On `errors_found`, the skill directs Claude to read that summary, fix the errors and recalculate again.